Kenji wrote careful expense-filing instructions for Claude and summarized them at the top as "Finance helper v2." His testers type things like "I need to get reimbursed for lunch," and he wants Claude to pick up his instructions at exactly those moments.

The part to rewrite is the `description` line in the frontmatter of his skill's `SKILL.md`. A skill in a Claude plugin tells Claude when and how to do a task, and Claude decides when to load the skill from that line. The description should therefore be written as the situations a user would be in:

```markdown
---
name: file-expense
description: File an expense report. Use when the user mentions a receipt, reimbursement, or expense, or asks to submit spending for approval.
---
```

To try it in Claude Code, Kenji loads the plugin and describes one of the named situations, such as a receipt he wants reimbursed.